**From failure to exception name in the Claude Agent SDK for Python**

Each kind of failure in the Claude Agent SDK for Python has a matching exception importable from `claude_agent_sdk`. A missing Claude Code installation corresponds to `CLINotFoundError`. Trouble connecting is `CLIConnectionError`, and JSON that cannot be parsed is `CLIJSONDecodeError`. When the process fails, catch `ProcessError` and read its `exit_code` attribute. A run that finishes with an error result gives `ResultError`, which inherits from `ProcessError`. The base error of the SDK is named `ClaudeSDKError`.

```python
from claude_agent_sdk import query, ProcessError

try:
    async for message in query(prompt="Hello"):
        pass
except ProcessError as e:
    print(f"Process failed with exit code: {e.exit_code}")
```